**When a connector's job may take longer than the timeout**

Suppose a tool on an MCP (Model Context Protocol) server kicks off a report export, and the export might still be running when Claude's tool call timeout arrives. In claude.ai and Claude Desktop, that point comes at 240 seconds. The server doesn't have to finish everything inside the call. It can take on the job first and deliver the outcome afterward. The feature that a server author uses for this pattern is MCP tasks.